A weekly deal flow slide ends up at `/home/claude/deal-flow-digest.pptx` after being assembled top to bottom in pptxgenjs: dark header bar, a row of four stat cards for Total Raised, # Rounds, Avg Pre-Money and Largest Round, logo-prefixed takeaways, a centered table of top deals linked to Capital IQ, then the footer. The layout and the 13.33-inch width constant are set like this:

```javascript
pres.layout = "LAYOUT_16x9";
const SLIDE_W = 13.33; // 16:9 slide width in inches
```

Following pptxgenjs pitfalls guidance, factory functions replace shared objects for shadows and repeated styles. This code structure belongs to funding-digest, a skill in the partner-built S&P Global plugin in the anthropics/financial-services repository.